The team behind a recipe app finds its cooking assistant slower and more expensive than it would like. Most questions are simple substitutions, such as what can replace buttermilk, but now and then someone asks how to rescale and retime a whole dinner menu. The developer's first idea is to stop Claude from reasoning before it answers.

On Claude Platform the better first step is to lower effort. At a lower effort setting responses get faster and cheaper, and Claude can still think about the rare hard request, like the dinner menu. Turning off thinking removes the up-front reasoning and lowers quality on tasks with several steps. There is also a practical limit: many Claude models don't allow thinking to be turned off at all. The developer should try `low` effort and measure the result before considering anything more drastic.